A developer at an appointment-scheduling software company writes a job that collects staff session transcripts once a quarter. The company's Claude Enterprise organization has HIPAA readiness enabled. Her first run returns only recent sessions, and none from the Claude add-ins that colleagues use.

Both gaps follow from how the Compliance API treats that setting. For organizations with HIPAA readiness enabled, local session data (sessions that users run on their machines or in Claude add-ins) covers Cowork and Claude Code only, and it is stored for 30 days. A quarterly job misses whatever has aged out, so she should run the export at intervals shorter than 30 days.

One more exclusion can explain missing records: sessions for which zero data retention is in effect are left out of the Compliance API's session transcripts, so her job shouldn't expect them.